An engineering manager, Yuki, is sketching how her team's Claude assistant lists a user's repositories. She draws an arrow from the application server to GitHub, and a teammate tells her it starts in the wrong box.

The teammate is right, because the assistant uses the Model Context Protocol (MCP). In an MCP flow, the MCP server, the program that provides the tools, makes the actual request to the external service. The MCP client inside the application server sends a `CallToolRequest` to the GitHub MCP server. That server contacts GitHub to fetch the user's repositories. GitHub responds with the repository data, and the MCP server wraps it in a `CallToolResult` and sends it back to the MCP client. Yuki redraws the sketch so that the arrow to GitHub leaves from the MCP server.